**How the prompt-caching ceiling is sized on the Claude API**

A savings ceiling is the most that one cost lever could remove from a Claude API bill. For prompt caching, the ceiling starts from one slice of spend: input that many requests share and that stays byte-for-byte identical between them. That slice is the would-be cached prefix. The estimate asks what happens to its cost when it is re-billed at the cache-read rate of the model in use. The read rate is a fraction of the base input price and differs by model, so the calculation needs the current rate for the specific model, and a figure borrowed from another model may be wrong.

The measured `uncached_input_tokens` cannot be used alone as the size of that slice. It mixes stable shared material with payload that belongs to a single request, and unique per-request payload can never be served from the cache. Reading the application's code shows which part is shared, so the usage number and the code profile have to be blended. Two kinds of workload end up with a small ceiling: one whose input is mostly unique payload, and one that is already well cached.

A published reference point bounds the result. Anthropic's range for prompt caching in agent loops is a several-fold cost reduction at high hit rates, with current figures on its Cost Optimization page. An estimate far beyond that range calls for a second look at the inputs.

Even a carefully bounded ceiling remains a planning number. It helps decide whether caching work deserves attention, but the result of the change is whatever gets measured when the change is validated.